The sample status table for `/claude-api hillclimb`, the eval loop for Claude-powered apps, illustrates two kinds of change. Round 1, a "when-to-search rule", lifted the test score from 0.62 to 0.70, while tool calls rose to 4.2 (1.4×) and `$/run` to $2.97 (1.1×). Round 2, `effort=medium`, scored 0.68 on test with s/turn of 11.2 against the baseline's 19.8, 310 output tokens (0.6×) and $1.40 per run (0.5×). The ratios are relative to baseline, and the figures are an illustration, not measurements of a named model.